**Q: I assumed the Claude Academy Vertex AI course has just one exam at the end. Is that right? And do I get anything for finishing?**

There is more testing than a single exam. "Claude with Google Cloud's Vertex AI" on Claude Academy contains 9 quizzes. Each of its eight modules closes with its own quiz, and the ninth is the final assessment quiz. After the final assessment, the course outline lists a completion badge.

For a sense of the time involved, Quiz 1 of 9, "Quiz on accessing Claude with the API", is listed at 5 minutes. That figure applies to the first quiz specifically.